**Following the link in a Claude Code account hold notice**

To learn more about an account hold that Claude Code reports, or to appeal it, open the link printed in the message itself. This is the right response to three wordings, two of which refer to Claude Design: `The account signed in to Claude Design is on hold`, `This Claude Design account is on hold`, and the more general `This account is on hold and can't sign in`.